**I assumed anything Anthropic does in our organization is tagged `anthropic_actor` in the Compliance API Activity Feed. Is filtering on that complete?**

It isn't, because Anthropic-originated activity can carry three different `actor.type` values.

`anthropic_actor` marks Anthropic acting on the organization, for example through internal tooling. Its `email_address` is always `null`, since Anthropic operators are not represented by individual email.

`system_actor` marks automated background processing by Anthropic systems, run without a user or customer credential. Its nullable `service` field names the process when that is known.

The third is easy to miss: a process that Anthropic runs on a user's behalf can appear as `user_actor` for that user instead of `system_actor`. A `user_actor` entry therefore doesn't prove that the signed-in claude.ai or Claude Console user took the action.